# When mcpdo refuses a socket path as too long

Socket paths have a platform limit of roughly 104 bytes on macOS and 108 bytes on Linux. If the socket for the mcpdo daemon in MCP Inspector v2 would exceed it, you get an immediate refusal, with an error telling you which variable to shorten. The path depends on where the daemon directory ends up. `~/.mcp-inspector` is the last fallback, `MCP_STORAGE_DIR` takes precedence over it, and the variable that overrides both is `MCP_INSPECTOR_DAEMON_DIR`.